**Q: We never set fast-track criteria in the claude-for-legal AI governance plugin. I'm guessing low-risk-looking systems get the short assessment anyway?**

No, they get the full one. In the `aia-generation` skill of Anthropic's `ai-governance-legal` plugin, what qualifies for the fast track (abbreviated treatment) is defined by your team's `~/.claude/plugins/config/claude-for-legal/ai-governance-legal/CLAUDE.md`. When that file has no fast-track criteria, the skill defaults to a full AI impact assessment and asks you what criteria you want captured for next time. Doubtful cases also run as full assessments. The skill explains the choice this way: "A fast track that turns out to be wrong is worse than a thorough assessment on something low-risk."